**The browser use and computer use toolsets under tool search**

The browser use toolset (`browser_toolset_20260801`) and the computer use toolset (`computer_toolset_20260801`) each act as one unit for deferred loading in the Claude API. Deferred loading means a tool stays out of Claude's context until the tool search tool discovers it. A toolset is deferred whole and expanded whole, so the moment Claude discovers it through search, each of its enabled member tools loads. This is why `defer_loading` must resolve to the same value on all enabled members.